Two weeks after setup, an employment attorney gets a termination review draft that is more cautious than his team would be. He wonders whether the tool is simply a poor fit. The employment-legal plugin, part of Anthropic's claude-for-legal repository, anticipates this moment. Its setup skill, cold-start-interview, tells Claude to end with a note headed "Your practice profile learns." The practice profile is the configuration written from the interview, and the note says it gets better as the plugins are used.

The relevant line reads: "When a skill's output feels off, that's usually a position to tune. The output will tell you which one." By the note's account, then, the attorney should look in the output for the position it points to and adjust that. He can ask for the change in plain words, run `/employment-legal:cold-start-interview --redo <section>`, or edit the config file.